**Q: So I've got my weather function's output and I want to hand it back to Claude through the API. What does that object look like, and how does Claude know which request it belongs to? Do I match on the tool's name?**

The match is made by ID rather than by name. In the Claude Messages API, the output goes back as a `tool_result` block with three fields: `"type"` set to `"tool_result"`, `"tool_use_id"` set to the `id` of the `tool_use` block that it answers, and `"content"` holding the tool's output. In Python, with `tool_call` being the `tool_use` block from Claude's reply:

```python
{
    "type": "tool_result",
    "tool_use_id": tool_call.id,
    "content": "The weather in San Francisco, CA is 72 degrees and sunny.",
}
```

Place the block in the `content` list of a user message, together with the results for any other `tool_use` blocks from the same turn.